A developer sells a contract-summarizing tool that customers deploy on whichever cloud they already use. He keeps one model name in a shared config file and assumed the same string would serve every deployment, including a new customer on Amazon Bedrock.

For Claude Opus 5.6 that assumption holds everywhere except Bedrock:

| Platform | Model ID |
| :---- | :---- |
| Claude API | `claude-opus-5-6` |
| Microsoft Foundry | `claude-opus-5-6` |
| Claude Platform on AWS | `claude-opus-5-6` |
| Claude Models on Google Cloud (Google managed) | `claude-opus-5-6` |
| Claude Models on Google Cloud (Anthropic managed) | `claude-opus-5-6` |
| Amazon Bedrock (bedrock-runtime) | `global.anthropic.claude-opus-5-6` |

His config needs one override for Amazon Bedrock (bedrock-runtime), set to `global.anthropic.claude-opus-5-6`. The two AWS entries are easy to confuse: Claude Platform on AWS takes the plain ID, and only Bedrock takes the `global.anthropic.` prefix.